Relevant emails retain subscribers, raise engagement and help campaigns convert, according to one email marketing listing on the Claude marketplace. To choose an audience, that plugin asks users to "Skip the filters" and simply describe the people they want to reach; AI then suggests matching audience segments. The plugin with this approach to segmentation is Migma.